**Q: Why would `parsed_output` be `None` from the Claude Python SDK?**

One cause is a `schema_enforcement_failed` stop, which models later than Claude 5.5 can return when structured output doesn't match the schema. If the response's `content` has no `text` block, `parsed_output` is `None` in Python and `null` in TypeScript. Check the stop reason before you read that field.

A similar trap exists for tool calls in both SDKs. At this stop reason, a stream helper's final message can end with a `tool_use` block whose `input` is incomplete. The block's presence doesn't make it safe to use, so read a strict tool's input only when the stop reason is `tool_use`.